**Annotated listing: `resized_size` for Claude images, in four notes**

This Python function predicts the dimensions the Claude API shrinks an image to, before padding. Pass `2576, 4784` for Claude 4.7 and later models and `1568, 1568` for all other models.

```python
import math

def resized_size(width, height, max_edge, max_tokens):
    def fits(w, h):                                         # note 1
        return (math.ceil(w / 28) * 28 <= max_edge and math.ceil(h / 28) * 28 <= max_edge
                and math.ceil(w / 28) * math.ceil(h / 28) <= max_tokens)
    if fits(width, height):
        return width, height
    if height > width:                                      # note 2
        h, w = resized_size(height, width, max_edge, max_tokens)
        return w, h
    aspect = width / height
    lo, hi = 1, width                                       # note 3
    while lo + 1 < hi:
        mid = (lo + hi) // 2
        if fits(mid, max(round(mid / aspect), 1)):          # note 4
            lo = mid
        else:
            hi = mid
    return lo, max(round(lo / aspect), 1)
```

1. Both sides, rounded up to a multiple of 28, must stay within `max_edge`, and the visual-token count must stay within `max_tokens`. Dimensions that already pass are returned untouched.
2. Portrait input is swapped, solved as landscape and swapped back. A 1075x1520 scan on a standard-tier model reaches this branch: neither side hits 1568, but 39 times 55 is 2145 tokens. The result is 924x1307.
3. The binary search keeps `lo` on a width that fits and `hi` on one that does not, ending at the widest fit.
4. Height follows from `aspect` and never drops below 1. Python's `round()` sends exact halves to the even neighbor, as the API does, and a version in another language must do the same.

The most reliable use of the result is to resize the image to it before sending, which beats rescaling afterward because Claude's coordinates then land unchanged on the image you sent. Drawing on the full-size original still takes scaling by original over resized dimensions.